**Decision guide: IdP-managed or Claude-issued auth for a Claude connector**

On Claude's Team and Enterprise plans, Enterprise-managed auth lets an admin authorize a connector for the entire organization. Every connector set up this way needs an identity source, and there are two: IdP-managed, which goes through your identity provider (IdP), and Claude-issued, which comes directly from Claude. These questions help you choose.

**Is single sign-on (SSO) enabled on both Claude and the connector?** IdP-managed auth depends on that. With SSO in place on both sides, the identity provider signs the user into the connector. If either side lacks SSO, the requirement is not met.

**Do you have no identity provider or SSO at all?** Claude-issued auth needs neither. Claude indicates to the connector which user signed into Claude, and it does so under an issuer URL unique to your organization. The connector's provider must support this option.

**How should users be identified?** IdP-managed auth inherits identity from the groups and roles a user already has in the identity provider. Claude-issued auth matches users at the connector by email address.

**What gets checked, and what gets sent?** With Claude-issued auth, Claude signs the sign-in for current members of your organization. Organization membership is the only thing it checks. It does not check SSO, multi-factor authentication (MFA) or the connector's own sign-in rules. At the admin's instruction, Anthropic sends each member's email address and a unique identifier to the connector, which a third party operates.

**Does release status matter to you?** IdP-managed auth is generally available, while Claude-issued auth is in beta.